The first steps for a Model Context Protocol (MCP) issue are four checks:

1. Check the server logs.
2. Test with the MCP Inspector, the interactive testing UI that connects to stdio or Streamable HTTP servers.
3. Review the configuration.
4. Verify the environment.

Beyond these, help is available through the MCP project's support channels, GitHub issues and GitHub discussions.